One screen of a spreadsheet add-in written in C# calls Claude through `client.Beta.Messages`, while the rest use `client.Messages`. The developer copied a working loop from another screen to show formula explanations live and keep the full reply, and now needs to know what to change in the copy.

The Claude API C# SDK has a separate aggregator class for the beta client. An aggregator collects stream events as they are read so that the SDK can build the final message. The non-beta version reads:

```csharp
var aggregator = new MessageContentAggregator();
await foreach (RawMessageStreamEvent streamEvent in client.Messages.CreateStreaming(parameters).CollectAsync(aggregator))
{
    // handle events
}
Message message = aggregator.Message();
```

For `client.Beta.Messages`, the class to collect with is `BetaMessageContentAggregator` rather than `MessageContentAggregator`. Events should be collected as they are read, because each extra pass over a stream sends a new request.